**`client.beta.skills.versions.download`**

`client.beta.skills.versions.download` downloads the content of a skill version with the Anthropic TypeScript SDK. It sends GET /v1/skills/{skill_id}/versions/{version}/content and returns a `Response`. The first argument is the `version`, followed by an object of request parameters. The method sits in the beta namespace; the non-beta `client.skills.versions` resource has `create`, `retrieve`, `list` and `delete` but no `download`. In the example `client` is the SDK client and `params` the parameters.

```ts
client.beta.skills.versions.download(version, { ...params }); // -> Response
```